**`GET /limits` in the Salesforce REST API**

`GET /limits` returns the limits of a Salesforce org, each one in this shape:

```
{Max, Remaining}
```

The salesforce-api skill reference in the claude-tag-plugins repository names `DailyApiRequests`, `DailyBulkApiBatches`, `DailyBulkV2QueryJobs`, `DailyAsyncApexExecutions`, `DailyStreamingApiEvents`, `HourlyTimeBasedWorkflow`, `DataStorageMB`, `FileStorageMB`, `SingleEmail` and `MassEmail`. It notes that there are more, so this list of ten is not complete.